**Can I write or edit a memory version by hand in Claude Managed Agents? I'd like to correct something in a memory store's history.**

Not directly, because memory versions have no `create` or `update`. At `client.beta.memory_stores.memory_versions` (Go: `client.Beta.MemoryStores.MemoryVersions`) there are three methods: `list`, `retrieve` and `redact`. `delete` and `archive` are absent as well.

Writes happen on the memories themselves. `client.beta.memory_stores.memories` offers `create`, `retrieve`, `update`, `list` and `delete`, so use `memories.update` to fix a memory's current state. For an existing version, `redact` is the only method beyond reading. Note the path: `memory_versions` sits directly under `memory_stores`, beside `memories`. These endpoints are in beta under `agent-memory-2026-07-22`, a header value that the SDK sets for you.